Before pushing journal entries into the company's accounting system, a controller wants to know whether the books balance and what is not ready to go. The TRES Finance ERP Pre-Sync report (PRE_SYNC_JOURNAL) covers this stage, and the tres-report-analyzer skill in the TRES Finance plugin for Claude Code has a two-tab checklist for it. On the Chart of Accounts Summary tab, Claude is told to list all accounts with their debit and credit totals and verify that debits equal credits. On the raw_data tab, it breaks down Configuration Status into Ready, Missing Account, Missing Fiat Value and other statuses. It lists every transaction with "Missing Account" status and counts transactions without fiat values. It also flags duplicate journal entries, meaning the same TX Hash appearing multiple times with the same account.